Server-to-server notifications from Xsolla, such as `user_validation`, `payment` / `order_paid` and `refund` / `order_canceled`, are known as webhooks and are received by a headless web shop's backend. The Xsolla AI Toolkit plugin in the Claude marketplace contains a skill that both implements that receiving backend and validates it. Among the plugin's eight skills, this is the one named webhooks-impl.